**Runbook: giving a new team its own workspace and Managed Agents environment**

Onboarding a team on the Claude API with the beta `anthropics/anthropic` Terraform provider takes two configurations. The provider signs in before it plans, and its credential decides the workspace, so a single `terraform apply` can't create a workspace and also manage Managed Agents resources inside it.

**Stage 1, organization.** Run this configuration with an organization-level credential. It draws on the organization types: `anthropic_workspace`, `anthropic_workspace_member`, `anthropic_service_account`, `anthropic_workspace_service_account`, `anthropic_federation_issuer`, `anthropic_federation_rule`, `anthropic_federation_rule_workspace` and `anthropic_external_key`. Of these, an Admin API key covers only workspaces, workspace members and external keys.

**Between the stages.** Obtain a credential for the new workspace in one of two ways:

- Sign in with `ant auth login --profile <new name> --workspace-id <id>`.
- Have stage 1 create a federation rule for the workspace. Stage 1 must then also declare an `anthropic_workspace_service_account` that adds the rule's service account to that workspace.

**Stage 2, Managed Agents.** Put `workspace_id` in the provider block as a guard, so that the provider halts if the credential acts in any other workspace.

```hcl
variable "organization_id" {
  type = string
}

variable "workspace_id" {
  type = string
}

provider "anthropic" {
  organization_id = var.organization_id
  workspace_id    = var.workspace_id
}

resource "anthropic_beta_environment" "dev" {
  name   = "my-dev-env"
  config = { cloud = { networking = { limited = {} } } }
}

output "environment_id" { value = anthropic_beta_environment.dev.id }
```

The cloud environment begins with limited networking. Add `allowed_hosts`, `allow_package_managers` or `allow_mcp_servers` when the team's work turns out to need them, and not before.

**Handover.** Terraform creates no sessions, so pass the environment ID, plus an `agent_id` output once an `anthropic_beta_agent` is declared, to the application that starts them. A deployment can also start sessions on its schedule.